**From one configured laptop to forty**

Tomás supports a game studio. On his laptop he has chosen **Claude Platform on AWS** and **Cloud vendor profile** in the configuration window of Claude Desktop on 3P (**Developer > Configure Third-Party Inference…**). He expected a model list to appear, and he dreads retyping everything on forty machines.

With an AWS profile, meaning a named profile on the device, Claude Desktop doesn't find the workspace's models. Tomás fills in the connection fields and adds at least one model under **Models**, such as `claude-sonnet-5-5`. He clicks **Test connection**, and when the test passes he clicks **Apply Changes** and **Save & Restart**.

For the other machines, he opens the configuration window again, clicks **Export**, and deploys the file with MDM, the studio's device management tool. Each machine still needs the named profile and Claude Desktop 19.9903.0 or later.